Why would two features of one commodity-price tracker be billed differently when both have Claude run scripts? The developer's "market brief" feature looks up cocoa prices online and computes trends. The "my ledger" feature computes the same trends from numbers the user types in.

The difference comes from how Claude Platform prices code execution, the sandbox in which Claude runs Bash commands and code. When a request includes web search or web fetch at `web_search_20260209`, `web_fetch_20260209` or later, code execution in that request adds nothing beyond standard token costs. The waiver covers the code behind dynamic filtering, where Claude trims web results before they reach the context window, as well as any code Claude runs directly.

The market brief request includes `web_search_20260209`, so its scripts are free. The ledger request has neither web tool, so standard code execution pricing applies to it.